One Claude API key fails shortly after a contractor is taken off a Claude Platform workspace, while a second key that the contractor also used goes on working. The difference comes from the key type. The key that failed was either the contractor's personal key, which stops shortly after its user leaves the workspace, or a key in the Claude Code workspace, which is bound to its creator. The surviving key could be a workspace key, the legacy type that has no owner.